About three seconds separate two timestamps in one example Access Transparency event: `2026-06-08T17:12:06.478035Z` and `2026-06-08T17:12:09.812446Z`. The earlier RFC 3339 string is when a person at Anthropic accessed the content, and the later one is when Anthropic recorded the `anthropic_access` event. Showing up in the Compliance API Activity Feed is a third moment, normally soon after recording though sometimes delayed, so the access might be older than the event's arrival suggests. The recording time is `created_at`; the true access time is `accessed_at`.